Fifteen unique headlines, refreshed every few weeks, with brand voice maintained and value propositions conveyed: that is the workload Anthropic's January 2026 article attributes to Google's responsive search ads. Strict character counts add to the difficulty, and Anthropic growth marketer Austin Lau said they make Google's copy requirements less flexible. He also noted that at his level of operation, copy has to be refreshed "very, very frequently." The article presents these demands as the problem Austin later addressed with Claude Code.